After a developer started clearing old material from a real estate research agent's history, the dashboard showed a smaller share of each prompt coming from the cache. The worry is that the change made runs more expensive.

Anthropic saw such a drop in its long triage runs on Claude Sonnet 5. With prompt caching and input trimming but no context lever, 95% of prompt tokens were cache reads. Adding context editing, which cleared older tool uses, brought that to 85%. Adding the prune, which rewrites large search results, also gave 85%: 89% on the first request after a task boundary and 81% on the other requests.

Those equal cache shares came with different bills. The prune cost 39% less than no lever, while context editing cost 4% more. The developer should therefore compare total cost per run alongside the cache-read share.